Responses to write operations in Anthropic's Admin API changed in Claude API version `2026-10-21`, along with the objects they relate to. Removing a member from a role-based access control (RBAC) group yields a response without `group_id`, and RBAC group members lack it too. Setting a workspace's rate limits yields a response without `group_type`, as do organization and workspace rate-limit entries. The field to read in the membership case is `rbac_group_id`; for rate limits it is `group.type`.